**If-then rules for finding data about Claude use in an organization**

Start from the shape of the answer you need, then apply the first rule that matches.

**If the answer is an aggregate figure,** such as usage or cost, use an analytics API. Anthropic provides two, the Claude Enterprise Analytics API and the Claude Code Analytics API, for IT, FinOps, and platform teams.

**If the answer is a record of an individual event,** use the Compliance API. Its per-event records are meant for security, legal, and compliance teams.

**If the data must arrive while activity is happening and land on infrastructure you operate,** use Cowork's OpenTelemetry logging or Claude Code monitoring. These stream per-event telemetry, with token, cost, and host metadata included, to a collector that your organization runs.

**If the answer is a whole session,** ask the Compliance API for the transcript. Anthropic retains per-session transcripts and returns them on request, so no collector is involved. Listing the sessions that users run in Claude apps and agents such as Cowork and Claude Code, and retrieving their transcripts, requires a Compliance Access Key. A Compliance Access Key that you already hold works for this when it carries the relevant scope. Session endpoints serve Claude Enterprise data only.

**If the answer describes how a Claude Enterprise tenant is arranged,** stay with the Compliance API. It enumerates linked organizations, members, roles, and directory groups, and it reads each organization's effective settings.

*Example.* "What did Claude Code cost?" matches the first rule. "What was said in this Claude Code session?" matches the fourth. "Which directory groups exist across our linked organizations?" matches the last.